Search results, the Claude Platform feature built on `search_result` blocks of your own citable text, have no per-model restriction on availability. Wherever an API and a platform are listed together for the feature, the status is Available and the model coverage is all models. This holds for the Messages API on seven platforms, and for Managed Agents on the Claude API, Claude Platform on AWS and Claude Models on Google Cloud (Anthropic managed).